To control when changes to resource types or arguments reach a Claude Platform Terraform configuration, commit the Terraform lock file. Such changes are possible because the provider involved has not left beta, and its resource types and their arguments may still shift. This advice applies to the Anthropic Terraform provider, the plugin that describes Claude Platform resources as code.